# Questions and answers: who can view chats shared to improve Claude?

These answers cover Claude Free, Pro and Max, and Claude Code when it is used with one of those accounts. They describe what happens once you allow your chats or coding sessions to help improve Claude.

**Who at Anthropic has access to the chats I share?**
Access is limited to a small number of personnel, namely people involved in model training.

**Is my email address attached when my data is reviewed?**
Before any review, your data is de-linked from your user ID, and your email address is an example of such an ID. The step is automatic, so you do not have to request it.

**What is the shared data for?**
It serves one purpose, which is making Claude better for everyone.

**Could Anthropic use it to contact me or advertise to me?**
No. Anthropic does not use such personal data to contact people, and it does not use it to sell or market anything to them.

**Will it feed a profile of me, or be sold?**
Neither happens. Anthropic does not build profiles about people from this personal data and does not sell the information itself to any third party.

**Are any conversations used for other purposes?**
Flagged conversations can be. When Anthropic's safety classifiers flag a conversation, Anthropic may still use it to detect harmful content, to enforce its policies, to advance its safety research, or to improve its internal trust and safety models.